Over several months, an operations lead's team has added various plugins and connections for the agents they run in incident.io. He suspects something has gone stale and wants a checkup, but he does not want anything altered until his team has reviewed the findings.

The doctor skill in the incident.io plugin for Claude matches that request. The marketplace listing says it reviews the health of an organisation's incident.io agent estate, a term for its plugins, skills and connections taken together. It then says what to fix. The listing is explicit that the skill does this "without fixing anything itself," so the output is advice and the repairs are left to someone else. The operations lead can ask Claude whether his incident.io setup is healthy, read what the doctor skill recommends, and decide with his team which changes to make.